A museum's IT administrator hears that curators have been letting freelance designers see exhibition drafts built as Claude artifacts. She wants to know who reached out to whom. The Compliance API answers this through its activity feed, `GET /v1/compliance/activities`. Whenever a member invites an email address from outside the organization to an artifact, or invites it again, the feed records a `claude_artifact_invite_created` activity. The activity lands in the organization of the artifact's owner, and its actor is the member who sent the invitation. She filters for that type:

```
GET /v1/compliance/activities?activity_types[]=claude_artifact_invite_created
```

Each result gives `claude_artifact_id` for the artifact, `claude_artifact_invite_id` for the invitation, `invitee_email` for the address it went to, and `role`. Because a page can hold fewer than `limit` items while `has_more` is `true`, she keeps paging until `has_more` is `false`.